A team wants Claude to skip thinking on requests it can answer directly, which is how adaptive thinking behaves on the Claude API. Their current model offers nothing but extended thinking, so the request fails with status 400. They can switch to a model with adaptive thinking now, or stay on extended thinking for the interim, knowing that it's deprecated. The `invalid_request_error` they received says `adaptive thinking is not supported on this model`.